**When an Admin API key is the wrong credential**

A script that holds only an Admin API key cannot read a service account's workspace membership through `GET /v1/organizations/workspaces/{workspace_id}/service_accounts/{service_account_id}`, because that route does not accept such keys. What it needs is an OAuth access token scoped to `org:admin`. Running `ant auth login --scope org:admin` produces one, and a workload identity federation rule can supply one too. This requirement belongs to Get Service Account Workspace Member, one of the beta organization endpoints of the Claude API.